Claude Tag settings, which govern Claude working as a teammate in Slack, exist at three levels. The top level is the organization's Slack defaults in claude.ai. Each Slack workspace comes next and inherits from those defaults. Each Slack channel is the lowest level and inherits from its workspace. The Claude Tag API, a beta for Claude Enterprise organizations, changes and audits the settings for workspaces and channels.